**Installing the Claude app from your terminal**

If you want to follow a local Claude Code session from your phone through Remote Control but haven't installed the Claude app, you can reach the correct app store without searching for it. The address claude.ai/mobile sends your phone to the right store, and Claude Code can display that address as a scannable QR code. The command that displays it is typed inside Claude Code:

```text
/mobile
```